**A discarded response and a message the server already stored**

Your agent uses async tools and decides to leave one of Claude's responses out of the conversation. The async tools procedure for this case has you alter the last `user` message you sent. Without a thread, that is an edit before the next request. On a message thread (Claude Messages API beta, `message-threads-2026-08-12`), the server already holds that message, and no later request can modify it. The fix happens on your side: edit the message in your own copy, then send the whole copy with `"thread": {"type": "create"}`. Starting a new thread this way is a replay.